The human-resources plugin from Anthropic's knowledge-work-plugins repository is installed with two commands, run in this order:

```bash
claude plugin marketplace add anthropics/knowledge-work-plugins
claude plugin install human-resources@knowledge-work-plugins
```

The first line adds the anthropics/knowledge-work-plugins repository as a plugin marketplace. The second line installs the plugin, which is identified as `human-resources@knowledge-work-plugins`, its own name followed by the marketplace name. The plugin covers people operations work such as recruiting, onboarding and compensation analysis.